**When should my Managed Agents event loop stop? I break on any idle event, and runs get abandoned halfway through.**

Idle doesn't always mean finished. On `session.status_idle`, check `event.stop_reason.type`. If it is `"requires_action"`, the session is waiting on your client, so keep streaming. Exit only for other stop reasons, and also exit on `session.status_terminated`.

In TypeScript, a plain `break` inside a `switch` leaves only the `switch`. Label the loop so that you can leave it from within:

```typescript
const stream = await client.beta.sessions.events.stream(session.id);
// send your user.message here

loop: for await (const event of stream) {
  switch (event.type) {
    case "session.status_idle":
      if (event.stop_reason.type !== "requires_action") break loop;
      break;
    case "session.status_terminated":
      break loop;
  }
}
```

The call is part of the `beta` namespace in `@anthropic-ai/sdk`.